Programmatic tool calling lets Claude invoke tools from within code execution, which lowers latency and token usage in multi-tool workflows. The tool search tool solves a separate problem: it lets Claude dynamically discover and load tools on demand from large tool catalogs. Anthropic launched both Claude API features in beta on November 24, 2025, and as of February 17, 2026 neither one required a beta header.